"Configuring your AI learning partner" is an exercise of about 15-30 minutes in Claude Academy's AI Fluency for Students course. The student starts a new conversation with Claude or another preferred AI assistant, or continues the conversation from Lesson 1. A student starting fresh shares the learning context document from Lesson 1. The student also shares the video transcripts from lessons 1 and 2, explains that the AI is being configured as a study buddy for ongoing use, and specifies that they want help learning, not completing assignments.